Anthropic's Banner Health case study describes the problem that came before the BannerWise AI platform: a heavy and growing administrative burden was causing Banner's care providers to burn out. After a full day of patient care, physicians were spending two to three more hours each night on chart preparation and intake processes. Among hematology oncology physicians, 20% of documentation time was occurring between 6 PM and 6 AM.